**Running ultrareview without an interactive session**

A script that needs ultrareview findings from Claude Code can read them from stdout and judge the run by its exit code, where 0 means success and 1 means failure. The timeout is 45 minutes unless `--timeout <minutes>` sets another value, and adding `--json` yields the raw payload. The non-interactive command with these properties is `claude ultrareview [target]`, for example `claude ultrareview 1234 --json`.